Porting refusal detection from the Messages API to Claude Managed Agents takes a change in where the code looks. A Messages API call that a safety classifier declines comes back as a 200 response with `stop_reason: "refusal"`, so a direct string comparison works there. A Managed Agents turn puts the marker in a nested `type` field, and the path to read is `stop_reason.type`. Add `stop_details.type` to the test as well, since it may be the sole indicator. In TypeScript:

```typescript
const messagesRefused = (stop_reason: string) => stop_reason === "refusal";

const agentTurnRefused = (
  stop_reason: { type: string },
  stop_details: { type: string } | null,
) => stop_reason.type === "refusal" || stop_details?.type === "refusal";
```